`get_final_message()` on a `client.messages.stream()` stream hands back a message that the Claude API Python SDK has already assembled. The SDK puts together three things from the stream's events: the text, the tool inputs and the usage. Application code should not collect them from events itself. This applies to the `messages.stream()` helper. The low-level form, `messages.create()` with `stream=True`, does no final-message accumulation.

```python
with client.messages.stream(
    model="claude-opus-5-6",
    max_tokens=64000,
    messages=[{"role": "user", "content": "Write a story"}]
) as stream:
    final_message = stream.get_final_message()
    print(final_message.content)
    print(final_message.usage.output_tokens)
```